During an on-call shift, Fatima notices a 412 status in the logs of a machine that runs self-hosted sandbox sessions, and she needs to know what it signals. The failing request went to the Claude API's Record Heartbeat endpoint, `POST /v1/environments/{environment_id}/work/{work_id}/heartbeat`, which keeps up the lease on a work item.

She should look at `error.details.error_code` in the response body. The value `heartbeat_precondition_failed`, which comes with HTTP status 412, means that the `expected_last_heartbeat` query parameter did not match the heartbeat the server has stored. Another worker may therefore hold the lease, which gives her a lead to check across her other hosts. This is not the only possible failure, since the endpoint can also return the API's general HTTP errors. The caller is typically the pre-built environment worker from the SDKs or CLI, which invokes the endpoint automatically.